Making `~/.azure` or `~/.config/gcloud` writable is the wrong response when `az` or `gcloud` can't find its credentials under Claude Code's Bash sandboxing. With write access, a sandboxed command could plant code that the tool executes later, beyond the sandbox. Instead, choose the specific commands you need, for example `az account show` or `gcloud projects list`, and run those unsandboxed, knowing they get all the access you have. List them in `sandbox.excludedCommands`.